**`connection_token_workspace_id` and billing access tokens**

`connection_token_workspace_id` is the API's name for an OAuth app's default workspace setting in Claude Platform OAuth (beta). The access token of a `billing:attribution` connection runs in that workspace and authenticates as the app's operator service account. Billing follows the connection: a request made with the token on `/v1/messages` or `/v1/chat/completions` is charged to that connection's customer. The token works only on a specific list of endpoints, and every other endpoint refuses it.